**Q: Claude API, beta org endpoints. To see who belongs to an RBAC Group, it's a GET on the group's members path, correct?**

Correct. The endpoint is named List RBAC Group Members, and it lists the members of one RBAC Group in your organization:

```
GET /v1/organizations/rbac_groups/{rbac_group_id}/members
```

Replace `{rbac_group_id}` with the ID of the group whose members you want to see. The HTTP method matters here, because the Claude API uses this same path for a second operation: sending **POST** to it calls Add RBAC Group Member, which adds a User to the group. Reading the membership takes **GET**.